**Q: Exact tool names in the bolna connector for Claude? I count nine.**

Nine is the right count. The bolna connector, which lets Claude manage agents on the Bolna voice AI platform and review call history and transcripts, exposes these tools:

```
create_agent
delete_agent
get_agent
get_execution
get_user_info
list_agent_executions
list_agents
list_batches
update_agent
```

Three of them, `create_agent`, `update_agent` and `delete_agent`, match the connector's write actions of creating an agent, updating its prompts and settings, and deleting it. The connector's read actions cover agents, call history, call details and transcripts, call batches, and account info with wallet balance. None of the nine tools places calls, starts batches, purchases phone numbers or spends balance.